Picture a Claude Code subagent that changes two files, one that Claude had edited earlier in your conversation and one it had not. Restoring code through `/rewind` reverts the first file and leaves the subagent's edits in the second, so undoing those takes Git or another version control system. This partial restore applies to all subagents other than a foreground forked skill. Two examples are a `context: fork` skill in its default background mode and a background `/code-review --fix` run.